**A new session confirms a WSL policy fix**

After an administrator repairs a WSL (Windows Subsystem for Linux) distribution in which Claude Code managed settings had replaced the organization's Claude Desktop policy, one step verifies the result: the user starts a new session. The repair being tested is the following entry in the Claude Code managed settings that the distribution uses, which gives `parentSettingsBehavior` the value `"merge"`:

```json
{
  "parentSettingsBehavior": "merge"
}
```